Claude Tag's admin settings include a channel search that can find any public Slack channel, including one that Claude hasn't joined yet. An admin looks up the channel there and sets Claude up for it in advance. Those settings apply once someone adds Claude to the channel in Slack. This capability was announced as a beta in the Claude changelog on Oct 20, 2026.